**When something fails: `tool.offer` and `tool.register` in sec-default compared**

The sec-default mod in Claude Code fails closed. "Continue past the user tier" means skipping the hooks of plugins in the `user` tier, where a person's installed plugins run; `prepend` and `append` are the organization's tiers.

| Situation | `tool.offer` | `tool.register` |
| --- | --- | --- |
| The mod's hook fails before passing the event on | Every tool continues past the user tier. | A `user`-tier caller is refused; every other caller continues past the user tier. |
| `managed-mcp.json` is present but cannot be read whole | Every `mcp__` tool continues past the user tier. | Such `user`-tier registrations are refused while the mark stands. |

An unreadable file is marked `managedMcpServersUnreadable` by the policy read, and its servers are never taken for none. Besides `tool.register`, only `tool.list` and `tool.offer` read the mark, so a person's plugins still load and still set whatever is not pinned. A server that the file names but the engine dropped with a warning remains named, and a warning about a server that loads is no failure.

At `tool.offer`, having no policy to read also sends every tool past the user tier. That hook reads policy through the memo, and a loop holds each answer until a mod asks again:

```ts
$.ui.invalidate("tool.offer")
```

At `tool.register`, ordinary operation lets `prepend` and `append` callers continue past the user tier and refuses `user`-tier callers while `allowedMcpServers` is set, empty included. Another hook's failure is handled by the engine: it pins the tool's name at this event, so a hook beneath that hands on a different name fails and the chain continues without it.